A teaching assistant running a workshop on Claude Code plugins wants to know which part of Anthropic's plugin-dev toolkit applies when students ask things like "how do I let people change my plugin's options?"

The answer is in the description of the plugin-settings skill, part of plugin-dev in the GitHub repository anthropics/claude-plugins-official. A skill's description states when it should be used. This one says it should be used when a user wants to make plugin behavior configurable, or asks about any of these phrases:

- "plugin settings"
- "store plugin configuration"
- "user-configurable plugin"
- ".local.md files"
- "plugin state files"
- "read YAML frontmatter"
- "per-project plugin settings"

Her students' question falls under making behavior configurable. The skill then documents the `.claude/plugin-name.local.md` pattern, which stores plugin-specific configuration as YAML frontmatter plus markdown content.